Any AWS commercial region can hold the AWS KMS key that Claude Platform or Claude Enterprise uses for customer-managed encryption keys (CMEK), so the person creating the key is free to pick among them. Latency is the reason to prefer one region over the others. When the goal is to keep it as low as possible, create the key in `us-east-2`.